Counting tool calls in Claude Code without blocking them takes a handler that fires just before each tool use, asks for a redraw, and passes the event on. In a mod, a plugin of event handlers (hooks), the event is `tool.call`, the redraw request is `$.ui.invalidate('ui.render')`, and `return next(e)` lets the tool proceed normally.

```javascript
let calls = 0

export function register(on) {
  on('tool.call', async ($, e, next) => {
    calls += 1
    $.ui.invalidate('ui.render')
    return next(e)
  })
}
```

Since `calls` sits at the top of this JavaScript file, other hooks in it share the count. The registration goes inside the exported `register(on)`, invoked one time as the mod loads.